Safari needs to be at version 14.1 or later, and Edge at 79 or later. For Chrome the minimum is 78, and for Firefox it is 76. These are the versions that the Zoom plugin's `ui-toolkit/web` skill, in the anthropics/knowledge-work-plugins repository, lists as supported by the Zoom Video SDK UI Toolkit.